**Moving a chat backend to batches**

*We've been calling Claude one request at a time through Claude Platform on AWS, and now I want to submit some of the work in bulk and check prompt sizes first. Will the existing role carry over? All the paths start with `/v1/messages`.*

The shared path prefix doesn't matter, because each route maps to a different AWS IAM action. Your current synchronous calls to `POST /v1/messages` use `CreateInference`. Submitting a message batch with `POST /v1/messages/batches` needs `CreateBatchInference`, and counting tokens with `POST /v1/messages/count_tokens` needs a third action, `CountTokens`. If the role holds only `CreateInference`, add these two:

```text
aws-external-anthropic:CreateBatchInference
aws-external-anthropic:CountTokens
```

Each action also authorizes requests that carry the `anthropic-beta` header, so beta variants of these routes need no extra action.